A contract citation that backs only part of a demand invites the counterparty to quote the full text in reply and turn the posture around. Consider a letter claiming that a section requires payment within a set window upon invoice receipt: the cited section has to supply all three elements, namely obligation, trigger and window. Otherwise the drafter should divide the cite among the sections that do, or claim less. This pinpoint-cite rule belongs to the demand-draft skill in the claude-for-legal litigation-legal plugin.